Fetching members' effective spend limits and period-to-date spend in a Claude Enterprise organization takes a URL and headers, with neither query parameters nor a request body required. The following curl command authenticates by placing the key after `Bearer` in the `Authorization` header and sends `2026-10-21` as the `anthropic-version`:

```bash
curl https://api.anthropic.com/v1/organizations/spend_limits/effective \
    -H 'anthropic-version: 2026-10-21' \
    -H "Authorization: Bearer $ANTHROPIC_API_KEY"
```

With `limit` omitted, a page covers at most 20 members by default. This Claude API method is the beta List Effective Spend Limits endpoint, which Claude Console organizations cannot use.